A regional manufacturer has decided to adopt Claude, but nobody on staff has planned an AI rollout before. The chief operating officer needs people who can help shape the plan and then carry it out.

For this, the Claude Marketplace has a part called "Scale with service partners." It offers certified experts: consulting partners and system integrators drawn from the Claude Partner Network. Their role, as the marketplace describes it, is to help organizations build their AI strategy and to implement and scale Claude. This differs from the marketplace's other two parts, which supply plugins and partner-built software; here the offer is expert help. The executive would visit claude.com/marketplace and open that part to find a service partner.